**A tool that rules and hook matchers can't name**

Permission rules and hook matchers in Claude Code refer to tools by name, using exact strings such as `WebSearch`. A tool that the API runs as a server tool, with no implementation in Claude Code, can fall outside that scheme. The advisor tool is such a case: no name exists for it that a permission rule or hook matcher could reference.